**Q: Any way to see which settings will actually apply, without launching the Claude CLI first?**

Call `resolveSettings()`. Version 0.2.136 of the Claude Agent SDK for TypeScript added it as an alpha feature. It lets you inspect the effective merged settings without spawning the Claude CLI.

The function also reads MDM (mobile device management) settings, namely plist, HKLM and HKCU, for parity with what the CLI does at startup. Settings delivered through those MDM locations are therefore taken into account in what you inspect. Keep in mind that `resolveSettings()` was released with alpha status.